**"Unassigned" and "no due date" in the quality register**

A row in the claude-for-manufacturing quality register reads *unassigned* when the run named nobody as owner, because a name is never guessed. It reads *no due date*, never overdue, when there is no committed date. Where a date exists, it is the next one committed: the escape clock, meaning the nonconformance report's notification deadline, and after that a customer-stated 8D due date. Anthropic's quality register record contract stores these values in `owner` and `due_date`.